Unified Claude is the arrangement that brings chat and Claude Cowork together on web, desktop, and mobile. Before it, a member of a Claude Enterprise organization had to pick one of the two before starting to work with Claude. Unified Claude removes that choice. A single conversation can now hold both kinds of work: the back-and-forth of chat, and agentic work, in which Claude runs code or works with files and returns finished work to review.